A travel booking gateway accepts any request whose token carries a good signature. During review, a colleague asks what stops an expired token, or one issued for the company's billing gateway, from getting through.

For agent identity tokens in self-hosted Claude Managed Agents (short-lived JWTs that the server signs to name an agent), a valid signature isn't enough. The receiving MCP server or gateway should also require all of these:

* `iss` equals the issuer URL, where the public keys are published.
* `aud` equals this receiver's own audience.
* `exp` is in the future.
* `iat` is not in the future.
* `typ` in the token's header is `agent+jwt`.
* `token_use` is `agent`.

The `aud` comparison turns away a token issued for another audience such as billing's, and `exp` turns away the stale one. An access rule allowing the token's `agent_id` is required as well.